**We allowlisted Claude Desktop's SSH helper programs by folder path on Windows. After an update, users stopped getting SSH prompts and new hosts are refused. What did we get wrong?**

The path rule is the likely cause, because the folder that holds Claude Desktop's sign-in helpers changes with each update. In your application control policy, allow `claude-ssh-askpass.exe`, `claude-ssh-broker.exe`, and `claude-ssh-proxy.exe` by publisher, which is `Anthropic, PBC`. Write the rule so that it matches any product name and any file version. Your symptoms fit blocked helpers: when Windows refuses to start them, `ssh` has no way to display its prompts, and it rejects any host whose key isn't already on record.